**PreModelSwitch decision precedence in Claude Code**

PreModelSwitch hooks run before Claude Code applies a requested model switch, in v2.1.251 or later, and more than one can respond to the same switch. If their decisions differ, Claude Code ranks them `deny` > `ask` > `allow`. A `deny`, which cancels the switch, outranks everything. An `ask`, which requests the user's confirmation, outranks an `allow`, which would let the switch proceed.